**Documenting a heightened or clean-team matter**

Three questions arise when a matter in Anthropic's employment-legal plugin is marked heightened or clean-team instead of standard. Why does it carry that level? Who may see its files? Is cross-matter context, meaning reading files across matter folders, permissible for it even when that setting is globally on? The matter-workspace skill in the claude-for-legal repository gives the answers a fixed home: they are written in the matter's `matter.md` file under the heading "Notes on confidentiality".